`ZoomVideoSDKSessionContext` holds the settings passed to `joinSession` in the Zoom Video SDK for Linux. The Zoom plugin's session-join example sets six fields on it: `sessionName`, `userName`, `token` (a JWT), `audioOption.connect`, `audioOption.mute` and `videoOption.localVideoOn`. For a headless setup, the example also assigns `virtualAudioSpeaker`, here an instance of a virtual speaker class named `VirtualSpeaker`.

```cpp
ZoomVideoSDKSessionContext ctx;
ctx.sessionName = "my-session";
ctx.userName = "Linux Bot";
ctx.token = "jwt-token";
ctx.audioOption.connect = true;
ctx.audioOption.mute = false;
ctx.videoOption.localVideoOn = false;

// For headless: add virtual speaker
ctx.virtualAudioSpeaker = new VirtualSpeaker();
```